**Q: I figured an exact user count looks more credible when presenting opportunity size. Does Anthropic's product-management plugin agree?**

A: It advises the opposite. The plugin's `synthesize-research` skill says to use ranges rather than false precision, and its illustrative example prefers "This affects 1,500-2,500 users monthly" to "This affects 2,137 users monthly". The skill gives three more pieces of advice for presenting opportunity sizing. Be transparent about assumptions and confidence levels. Show the math behind an estimate, as in its sample wording: "Based on support ticket volume, approximately 2,000 users per month encounter this issue. Interview data suggests 60% of them consider it a significant blocker." Finally, compare opportunities against each other to create a relative ranking, not just absolute scores.